"Return more per call" is the practice of designing a Claude API agent's tools so that one tool call delivers more data. It takes two forms: larger result pages, and tools that accept several IDs in a single call. A heavy task then completes in fewer model calls, and each call avoided is one less wait for a first token. The limit is size: bigger results mean more input tokens and a context that grows faster, so the gain has to be weighed against both.